Anthropic's automated docs harness needs to confirm that the Python orchestration mode example for the Claude API compiles and finishes quickly, without the full fan-out to parallel subagents. The example therefore has a reduced configuration: one main turn, one turn per subagent, and at most 2 subtasks. An environment variable triggers it, and anyone running the example for real should leave that variable, `DOC_TEST_MODE`, unset.